**Decision Guide: Matching a Video Need to Cardboard**

Cardboard is an AI video editor available as a plugin in the Claude marketplace. The questions below help match a need to what its listing says it does.

**Do you need video but not want to learn a timeline?** That is the audience Cardboard names. It lists creators, bloggers, youtubers, podcasters, marketers, engineers, founders, designers, product managers, builders, editors, educators, small business owners and teams.

**Are you unsure how the video should be structured?** Begin from a recipe, which is Cardboard's term for a template. There are 50+ recipes, including ones for launch videos, product showcases, podcast clips and travel montages, and the pacing, order and text can be refined afterward.

**Is the footage cluttered?** Cardboard states that it can strip out bad takes, filler words and pauses.

**Are you looking for one particular line?** It says it can locate the exact moment someone said something.

**Does the video need supporting visuals?** Cardboard can insert stock or archival B-roll, the supplementary footage cut in alongside the main shot, where it fits.

**Does it need text or sound?** The listed additions are animated titles, word-by-word captions, music, sound effects and a voiceover.

**Does the picture itself need changing?** Cardboard offers three options: reframing so the speaker stays in shot, removing the background, and applying a color grade to alter the look.